**An annotated commit message for a code execution upgrade**

A good commit message for this change records what moved, what stayed and what still needs attention. The example below comes from an application that calls the Claude Messages API with the code execution tool, the sandbox in which Claude runs code.

```text
Move code execution tool off the legacy version

Tool type is now code_execution_20250825.
Beta header no longer required.
Python prompts untouched.
Result parser updated for new block types.
```

```diff
- "type": "code_execution_20250522"
+ "type": "code_execution_20250825"
```

*"Tool type is now…"* The diff shows the single line that selects the new version. With it, the tool grows from Python-only execution to Bash commands and file operations.

*"Beta header no longer required."* The legacy `code_execution_20250522` tool used the header `code-execution-2025-05-22`. Neither `code_execution_20250825` nor any later version needs a beta header, so there is no replacement value to look up.

*"Python prompts untouched."* Python code execution that worked on the legacy tool continues to work exactly as it did. Python-only workflows require no edits, which is why the commit contains none.

*"Result parser updated…"* This line covers the part that is easy to miss. Backward compatibility applies to running Python; it does not keep the old response shape. After the switch, the API no longer returns the `code_execution_result` blocks it used for Python execution. Results arrive as `bash_code_execution_result` for Bash and `text_editor_code_execution_*_result` for file operations. Any application that inspects responses programmatically should have its handling reviewed as part of the upgrade, and a commit that changes the `type` string while staying silent about parsing deserves a question from whoever reads it.